**Getting files into a Bedrock agent session**

To hand input files to a Claude Managed Agents session on Amazon Bedrock, where the service is in beta, you name them when you create the session. You can point to files and folders in the session's sandbox. Sessions on AgentCore Runtime have an extra choice: files and folders held in Amazon S3 buckets. Naming locations this way replaces the mechanism that the Claude API instructions for adding files describe, because Amazon Bedrock offers no Files API for Claude Managed Agents.